A developer sketching a stargazing app plans an agent that writes a short sky guide every evening. He pictures each run as throwaway, gone once the guide is published, and has planned no cleanup at all.

Scheduled deployments in Claude Managed Agents (beta) fit the nightly cadence, but the sessions they start are stateful resources. A transcript stays until it is deleted, so if he wants old ones gone, removing them is a job for his own code or routine. The data-handling status reflects this. Managed Agents is not eligible for zero data retention (ZDR), with one exception: self-hosted Managed Agents under Legacy ZDR. It is not eligible for HIPAA either, and that holds for every Managed Agents sub-feature, scheduled deployments among them.